**`tool_use_result` shape for subagent MCP results with `_meta`**

`tool_use_result` on a subagent's MCP `tool_result` frame changed shape in version 0.3.232 of the Claude Agent SDK for TypeScript. For frames whose result carries `_meta`, it had been a bare value, and the release changed it to an object that matches main-loop frames:

```ts
{ content, _meta }
```

The change was stated for subagent MCP results that carry `_meta`.